The `/ramp` skill, which onboards students in the legal-clinic plugin of Anthropic's claude-for-legal repository, teaches them to verify every citation before it goes into anything. Its stated reason concerns `/research-start`, the plugin's command for beginning legal research, which returns a roadmap of statutes to check, case law areas and search terms. In the skill's words, `/research-start` "gives leads, not authorities."